**Q: Do I have to use the draft-design-system skill, or can I hand-write a design system for Claude Desktop on 3P?**

The skill is optional. To write a design system yourself for Claude Desktop on third-party (3P), create three files: `README.md` for the brand in words, `tokens.json` for the exact values, and `tokens.css` for the same values as a stylesheet.

Follow three rules in `tokens.json`. Keep the documented structure, which is `"version": 1` plus the `color`, `type`, `spacing`, and `radius` sections. Use each name only once. Write colors as hex (such as `#0b5fff`), `rgb()`, `hsl()`, or `oklch()`.

In version 6.6395.0 or later, you can omit `tokens.css` for a folder added in Settings, though a plugin always needs it.